A university department administrator is told that the lab equipment service contract is "up soon." She doesn't have the date, the current terms or a record of what has been spent, and she can't tell whether the price is in line with other agreements.

If a procurement connector is connected, the `/vendor-review` skill in the Operations plugin of Anthropic's anthropics/knowledge-work-plugins repository retrieves this information. The skill writes the connector as the placeholder `~~procurement`. With it connected, the skill pulls current contract terms, spend history and renewal dates, and compares pricing against existing vendor agreements.

She invokes `/vendor-review` with the service company's name and states that the context is a renewal decision. These lookups depend on the connection. When no procurement tool is connected, the command works standalone, and she supplies details such as contract terms and pricing herself.